# Reference note: devices in the iOS Simulator pane

In the iOS Simulator pane of Claude Code Desktop (public beta, macOS), the word "device" means a simulated iPhone or iPad. It does not refer to physical hardware. Xcode provides these simulators, and you manage them in Device Hub on Xcode 27 or under **Window > Devices and Simulators** on Xcode 26 and earlier.

**Which device you see.** The pane displays the device in which the app really launched. To control that choice, put the device name in your request to Claude:

```text
run it on the iPhone SE simulator
```

Claude then builds and launches for that device.

**Sharing devices with Apple's tools.** Devices aren't private to the pane. When Claude boots one, it also shows up in Apple's Simulator app, or in Device Hub on Xcode 27. The reverse holds too: if you booted a device earlier, Claude can install your app on it.

**Version constraints by target.** The recommended versions are Xcode 26.x and Xcode 27, and either works with the pane. Some targets ask for more:

| Target simulator | What to know |
|---|---|
| iPhone Duo | Xcode 27.1 or later, plus additional requirements |
| Apple TV | Additional requirements apply |
| Apple Vision Pro | Additional requirements apply |

A Mac with only Xcode 26.4 installed can use the pane, but it cannot test on an iPhone Duo until Xcode 27.1 or later is in place.